The tags *measured*, *quality not checked* and *proposed* label the diffs that come out of a measured latency search on a Claude API workload, where many changes are weighed on an eval. Each tag follows from the lever's status in the options table, which has one row per lever. A change whose status is kept, dropped or can't tell is *measured* once it has met the eval and *quality not checked* until then. A change with the status not tried is *proposed*.